The case selector in the `dcf-model` skill (Anthropic's financial-services repository) works through a consolidation column, a column that uses INDEX or OFFSET formulas to pull values from the chosen scenario block. The skill forbids nested IF formulas scattered throughout the model. Its recommended pattern is:

```
=INDEX(B10:D10, 1, $B$6)
```

Here `B10:D10` holds the Bear/Base/Bull values, `1` is the row offset and `$B$6` is the selector cell containing 1, 2 or 3. Projections then point at the consolidation column. Year 1 revenue is `=D29*(1+$E$10)`, where `$E$10` is the consolidated Year 1 growth value. Centralizing scenario logic this way makes the model easier to audit and maintain.